A regulatory affairs specialist has seen draft protocols where the part on side effects was thin, with definitions left for later. She wants to know whether a Claude-generated draft will cover it fully.

In the clinical-trial-protocol skill from Anthropic's healthcare plugin (repository anthropics/healthcare), the Step 4 subskill tells Claude to write protocol Section 8.3, Adverse Events and Serious Adverse Events, at about 300 lines. It flags completeness explicitly: "CRITICAL: Generate ALL subsections 8.3.1-8.3.9 with complete regulatory definitions." Those subsections include the definition of adverse events (8.3.1), the definition of serious adverse events (8.3.2), classification by severity, relationship and expectedness (8.3.3), the time period and frequency for assessment and follow-up (8.3.4), adverse event reporting (8.3.5) and serious adverse event reporting (8.3.6). The README still calls the result a preliminary protocol that requires professional consultation.